A database administrator at an online travel agency worries about one scenario above all: an automated AI agent altering a bookings table that nobody authorized it to change, with the damage discovered only afterward. Cyera, an AI security platform on the Claude Marketplace, lists a capability aimed at this under "Stop Agents from Executing Destructive Actions." According to Cyera's listing, it intercepts three kinds of action: out-of-policy commands, unapproved database modifications, and unauthorized external transfers. The timing is the point Cyera stresses. The interception happens at execution, before those actions can cause harm. The administrator's fear falls under the second category, unapproved database modifications, and the same mechanism, as Cyera describes it, also covers commands that break policy and transfers to outside destinations that were not authorized.